**Q: New to JWT audiences. My token says `"aud": "claude-workloads-prod"`. Would setting the rule's audience to `claude-workloads` be close enough for Anthropic's Workload Identity Federation?**

It wouldn't match. The `audience` matcher in a federation rule's `match` block looks for that exact string in the JWT's `aud` (audience) claim, so part of the value doesn't count. Set the matcher to `claude-workloads-prod`.

When `aud` is an array, one element that matches exactly is enough, and the other elements don't matter to this check. A token with `"aud": ["internal-tools", "claude-workloads-prod"]` would satisfy the same matcher. Pair `audience` with `subject_prefix`, `claims`, or `condition`, because Anthropic rejects a `match` block that contains `audience` alone.